A monthly cap of 500.00 USD on a Claude Enterprise member's usage credits is recorded as `amount` `"50000"` (a string in minor units), `currency` `"USD"` (the ISO 4217 billing currency) and `period` `"monthly"`. An unlimited setting has `amount` `null` instead. The record also holds `scope`, the single level it is written at, plus RFC 3339 `created_at` and `updated_at` times. An `id` beginning with `spl_` and a `type` of `"spend_limit"` identify it. The Claude Enterprise Admin API, in public beta for Enterprise plans with usage credits enabled, calls this record the SpendLimit object.